**Q: The marketplace CI actions in anthropics/claude-plugins-community each bring their own input-safety checks and rely on a bot, correct?**

No on both counts. All three actions (`validate-plugins`, `bump-plugin-shas` and `scan-plugins`) are bot-free, and they share a single file of safety predicates instead of carrying separate copies. That file is `validate-plugins/lib/common.sh`, so it sits inside the `validate-plugins` action and the other two reuse it.

The shared predicates cover three things: a host allowlist, a metacharacter blocklist, and quoting/`--` discipline. Anyone reviewing those safeguards for any of the three actions should read `common.sh`. The repository's README marks anthropics/claude-plugins-community as deprecated, to be archived and then deleted.